A crossword publisher wants a small command-line tool for its editors, with five commands: send off a pile of clue-writing prompts, check progress, download answers, stop a job, and show past jobs. The developer expects to hunt through several parts of the SDK.

All five map to one namespace. The Message Batches API processes Messages API requests asynchronously at 50% of standard prices, and the Anthropic Python SDK puts a batch's whole lifecycle under `client.messages.batches`:

```python
import anthropic

client = anthropic.Anthropic()

batch = client.messages.batches.create(requests=requests)  # submit
batch = client.messages.batches.retrieve(batch.id)         # check status
outputs = client.messages.batches.results(batch.id)        # iterate outputs
client.messages.batches.cancel(batch.id)                   # cancel
batches = client.messages.batches.list()                   # enumerate batches
```

Here `requests` is the list of prepared batch requests. `create` takes that list, while `retrieve`, `results` and `cancel` each take the batch ID. The lines above are a map of the tool's commands rather than one script; `results` is read after `processing_status` reaches `"ended"`.